**`chunk_text` counts characters**

`chunk_text` is the helper that prepares a document for meta-summarization (summarizing pieces separately, then merging the results) in Anthropic's Python example for the Claude API. It takes the document as a string and returns a list of slices. The `chunk_size` parameter defaults to 20000, and its unit is characters, not tokens, because the function uses ordinary string slicing.

```python
def chunk_text(text, chunk_size=20000):
    return [text[i : i + chunk_size] for i in range(0, len(text), chunk_size)]
```